A county's digital services lead is rolling out Claude for Government in phases. Her analysts should get the desktop app now, while the coding tool waits until the developers finish training. She had planned to email everyone a list of approved apps. The **Products** step of the setup wizard addresses this directly: it sets which Claude products members can sign in to, such as Claude Desktop, Claude Code, and Claude for Microsoft 365. The step is optional, so setup can proceed without it. Where she finds it depends on how many active organizations her tenant has. With one, **Products** appears in the tenant setup wizard. With more than one, each organization's owner completes it in their own organization setup wizard.